Patching is the sixth and last step of the find-and-fix loop in Anthropic's guide "Using LLMs to secure source code" (May 27, 2026), and it is where the loop closes and vulnerabilities get fixed. The guide says the step also helps improve the threat model based on verified findings, by updating trust boundaries or components that need more scrutiny. Past findings are fed into the next scan's context as well. Each cycle hardens the codebase and makes the next scan better informed.